Long Zoom chat threads pile up overnight at a shipping company, and the operations manager wants a bot that condenses them for the morning shift. Diego, the engineer assigned to it, asks which kind of example project to study.

The LLM-enhanced bot, a chatbot that draws on a large language model, is the matching shape in the Team Chat sample comparison of the partner-built Zoom plugin for Claude, found in Anthropic's knowledge-work-plugins repository. The comparison says it is best when summarization or assistant behavior is wanted, and calls it a "Good reference for prompt assembly and response shaping."

It also attaches a watch-out: this shape "Requires stricter latency and fallback design." Diego can study such a sample to see how prompts are put together and how replies are shaped, while planning for response time and for what the bot does when the normal path fails.